Console Admin API keys authenticate requests to the Admin API, which manages a Claude Platform organization's members, workspaces, invites and API keys. Each one begins with `sk-ant-admin...` and travels in either the `x-api-key` header or the `authorization: Bearer` header. Provisioning is limited to organization members who have the admin role. This key isn't accepted by the service-account, federation-issuer and federation-rule endpoints, nor by default for sensitive actions in a Claude Console organization, since those need an `org:admin` access token.